**I thought the choice about model training in Claude was a one-time decision. Am I stuck with what I picked?**

No, the choice isn't permanent. Users of Claude's consumer plans (Free, Pro and Max) can change their privacy settings for model training at any time. The control is the Model Improvement setting, which governs whether Anthropic may use your chats or coding sessions to improve Claude. You find it in Privacy Settings at https://claude.ai/settings/data-privacy-controls. Turning it off stops your previous and new chats or coding sessions from being used for future training, though data in training runs already in progress, or in models already trained, is still included there.